**No `sessionStatusLine` entry in `main.log`**

An absent `sessionStatusLine` entry in `main.log`, when the status line is missing in Claude Desktop on third-party (3P), has two possible meanings. Either the status line program printed nothing, which isn't logged, or the `sessionStatusLine` key hasn't reached the app. The status line is the organization's own text above the message box. In this situation, restart Claude Desktop and check which configuration source applies on the device.